**Q: I'm reviewing a PR on the Anthropic C# SDK that uses an API response without checking it. My understanding is that I shouldn't flag that. True?**

True, with two exceptions. REVIEW.md in anthropics/anthropic-sdk-csharp says not to report a missing runtime check of an API response, a missing runtime type check of input the caller's types cover, or missing client-side validation, and not to suggest one as an idiom or for robustness. The exceptions are a value that decides a security or permission question, and a read into an error body that may not be an object where the read would otherwise throw, though the fields it reads still pass through as-is. Reviewers also leave out what an application can do to its own process, credentials or telemetry.